Reading the Claude Code managed settings of a single RBAC (role-based access control) Group takes a GET request with that group's ID placed in the path where `{rbac_group_id}` appears:

```
GET /v1/organizations/claude_code/managed_settings/rbac_groups/{rbac_group_id}
```

The call retrieves the settings for that one group rather than listing every group that has them. Among the Claude API's beta organization endpoints, it is titled Get RBAC Group Claude Code Managed Settings.